**Where to find techniques for better image results from Claude**

A developer whose image prompts produce miscounts or misread units has several techniques to try: give Claude a role and ask it to think step by step, put the question directly in the picture, or supply a few worked examples first. All three are demonstrated with the Anthropic Python SDK and the model ID `claude-opus-5-5` in one Claude Cookbook notebook. Alex Albert wrote it, it was published on May 8, 2024, and its title is "Best practices for using vision with Claude."